Aisha owns a small architecture studio and has just set up a new Claude Team plan. One employee reports that she invited a contractor to a floor-plan artifact by email, while another says he can't open his artifact to anyone with the link. Aisha suspects a bug.

Both results follow the defaults. On Claude Team and Enterprise plans, an owner decides whether users can share artifacts outside the organization. On Team plans, email invitations outside the organization start on. External sharing, the setting that makes "Anyone with the link" generally available, starts off.

One exception applies: External sharing does not start off if the Team was created by upgrading a Pro, Max, or Ultra account in place. Aisha created hers fresh, so as owner she can turn External sharing on or allow individual artifacts.